`ScheduleWakeup` sets the timing of a self-paced `/loop` in Claude Code, meaning a loop in which Claude picks when each iteration runs. At the end of every iteration, Claude calls the tool and chooses a time for the next one, no sooner than one minute and no later than one hour away. Calling it with `stop: true` cancels the pending wakeup and ends the loop. A wakeup that is still pending shows up in `session_crons` in Stop hook input.